**Removing a Claude Tag Slack channel from the command line**

From a shell, a Slack channel is removed from Claude Tag, with no way to restore its data, by a DELETE request that carries the API key in an `Authorization: Bearer` header. Two optional headers can be added, `anthropic-version: 2026-10-21` and `anthropic-beta: experimental-claude-tag-2026-10-21`.

```bash
curl https://api.anthropic.com/v1/organizations/claude_tag/slack_channels/$ID \
    -X DELETE \
    -H 'anthropic-version: 2026-10-21' \
    -H 'anthropic-beta: experimental-claude-tag-2026-10-21' \
    -H "Authorization: Bearer $ANTHROPIC_API_KEY"
```

Here `$ID` stands for the channel identifier, which starts with `slch_`. The command calls Remove Slack Channel, a beta organization endpoint of the Claude API.